Sharing projects and collaborating on them in Claude requires a Team or Enterprise plan, because no individual plan offers it, whether Free, Pro, Max or Ultra. Three other features are divided the same way between organization and individual plans. Despite its name, Enterprise search comes with Team as well as Enterprise, and so do Claude Tag and Claude Motion.